Five offices in five cities report to one regional sales manager, and she is choosing where to hold an outdoor team day. She would like to see the weather in all five at once, and the air quality too, instead of looking each city up separately.

Two widgets in the Tomorrow.io Weather MCP App for Claude make these comparisons. Multi-Location Weather lays out current conditions side by side for up to 6 cities. Multi-Location Air Quality compares AQI, the Air Quality Index, across up to 6 locations. Both stop at six, so her five cities fit in each. The weather widget compares current conditions. To get one, she asks Claude in plain words; the app's listing gives "Compare air quality in LA and Beijing" as a sample request.